Whether a donor list may go into Claude is a question that one nonprofit example on Claude Academy takes up directly. A development associate needs to write thank-you letters, and because she is careful with donor information, she asks first, ahead of connecting a tool or sharing the list. Her case is the example titled "Check your AI use policy with Claude".